The build of a chess coaching bot fails on one line. Its developer wanted Claude to decide for itself how long to reason about a position, had seen `anthropic.ThinkingConfigParamOfEnabled(N)` in older code, and guessed at a matching function named `ThinkingConfigParamOfAdaptive`.

That helper does not exist in the Anthropic Go SDK. The mode the bot needs is adaptive thinking, recommended for Claude 4.6+ models, in which Claude picks when and how much to think. It is configured by writing the union struct literal directly. First put the adaptive variant in a variable, then pass its address as `OfAdaptive`:

```go
adaptive := anthropic.ThinkingConfigAdaptiveParam{Display: anthropic.ThinkingConfigAdaptiveDisplaySummarized}
params := anthropic.MessageNewParams{
    Model:     "claude-opus-5-6",
    MaxTokens: 16000,
    Thinking:  anthropic.ThinkingConfigParamUnion{OfAdaptive: &adaptive},
    Messages: []anthropic.MessageParam{
        anthropic.NewUserMessage(anthropic.NewTextBlock("Was 1. e4 e5 2. f4 sound?")),
    },
}
```

The finished `params` value goes to `client.Messages.New(context.Background(), params)`.